**How much do Claude Fable 5.2 and Claude Opus 5.6 drop off outside English?**

Very little on Global-MMLU, the 42-language extension of the MMLU test set. Anthropic reports zero-shot scores for 14 non-English languages, each as a percentage of the same model's English score, using adaptive thinking at `max` effort.

Claude Fable 5.2 ranges from 98.5% in Yoruba up to 99.8% in Spanish. Claude Opus 5.6 ranges from 97.2% in Yoruba up to 99.6% in Spanish. Both models therefore have the same lowest and highest languages.

Read each range on its own. The figures compare languages within a model and aren't meant for ranking Fable 5.2 against Opus 5.6, and differences under about 1 percentage point are within measurement noise.